**A session-limited token or the wrong account in Linked billing**

A token limited to one session can't check or end a customer's link, even when it belongs to the app's own operator service account. A caller that isn't the operator service account of the app identified in `oauth_app_id` can't either. In Claude Platform OAuth's Linked billing, currently in beta, both situations end in `403`, and the rule applies equally to `GET /v1/user_profiles/{id}`, which checks status, and `POST /v1/user_profiles/{id}/unlink`, which unlinks.